**Q: Once the Vanta plugin is installed in Claude, I can just type ordinary questions, right? What sort of thing should I ask?**

Right. After installation, the Vanta plugin for Claude is used by asking questions in plain language. Its listing in the Claude plugin marketplace suggests four prompts to try: "What's my SOC 2 completion status?", "Show all my most important failing tests", "Draft a PR to fix my infrastructure misconfigurations within this repo", and "Summarize our gaps ahead of the audit". These range from checking status and triaging failing tests to drafting a pull request (PR) and preparing for an audit. The listing points to the Vanta Help Center for more information.